An engineer at a freight logistics startup is building a wall dashboard that shows the jobs handed to the company's self-run agent workers. The dashboard only needs to look at those jobs and their statistics.

Claude Platform on AWS has one IAM action that fits: `aws-external-anthropic:GetEnvironment`. It covers reads of a single environment together with its work items, which are the jobs a self-hosted worker processes. Four routes fall under it:

```text
GET /v1/environments/{id}
GET /v1/environments/{id}/work
GET /v1/environments/{id}/work/{work_id}
GET /v1/environments/{id}/work/stats
```

With this grant the dashboard can fetch the environment, list its work, open one work item and pull work stats. Polling for work at `GET /v1/environments/{id}/work/poll` is a `GET` request too, but it belongs to `ProcessEnvironmentWork`, which the dashboard does not need.